Deadline hygiene is one of the checks in `/ip-legal:portfolio --audit`, the audit mode of the portfolio skill in Anthropic's ip-legal plugin (claude-for-legal repository). It looks for three things. Deadlines in `grace` status cost a surcharge, but acting now avoids lapse. Assets that are `lapsed` without being marked `abandoned` or `cancelled` need to be revived or have their status updated. Assets with no `next_deadlines` computed point either to missing data or to a jurisdiction that the skill doesn't know.